During a signing key rotation on a self-hosted Claude Managed Agents server, the key set for agent tokens can contain extra public keys that the server doesn't sign with. Those keys show up on your web host only when two steps are done: `export-issuer` is given the list, and its files are published once more. The list itself is a set of paths to PEM public keys, kept in `agent_identity.published_key_files` (environment variable `CMA_AGENT_IDENTITY__PUBLISHED_KEY_FILES`).